# Planning note: what each MCP tunnel certificate option asks of your team

Before deploying a Claude Enterprise MCP tunnel to Kubernetes, estimate the work that comes with each source of the proxy's server certificate. That certificate must come from a certificate authority (CA) that the tunnel trusts.

| Option | Setup component | Your part |
| --- | --- | --- |
| Setup token | The install runs it first | Supply an Owner's setup token (the tunnel certificate API it uses is in beta) |
| Your own CA | It receives your CA | Create the CA and replace it in time |
| Your own server certificate | None, and no renewal job | Create the CA, then issue and renew the certificate |

**Dates to track.** The CA for "Your own CA" is valid for 1825 days, or 5 years. Schedule its replacement for more than 90 days before it expires. With "Your own server certificate", nothing in the deployment renews the certificate, so someone has to do that ahead of its expiry.

**Certificate system work.** "Your own server certificate" calls for a self-signed root CA, dedicated to the tunnel and meeting all the CA certificate requirements, with its certificate saved as `ca.crt`. That root directly issues `tls.crt` and `tls.key`, which must meet all the server certificate requirements.

**Limited places.** A tunnel has two places for CAs, and a new CA fills one. If a CA created for "Your own server certificate" is already active on the tunnel, take its `ca.crt`, and drop the tasks of creating and adding a CA.

**Adaptation.** The chart's deployment steps yield a reference deployment. Fitting it to your organization's security requirements is your responsibility.